**Q: We collect public input through messaging apps and forms, and it's a mess to summarize. Has a small team built something for that with Anthropic's tools?**

One has, according to a testimonial on Anthropic's Claude for Nonprofits page. A team that described itself as "smaller than a soccer squad" was working to turn thousands of citizen suggestions into credible government policy. It said Claude Code, Anthropic's coding tool, helped it rapidly prototype and iterate on a tool that turns feedback from WhatsApp, voice notes and forms into traceable, clustered reports. The aim, the team said, is for governments to see both the aggregated suggestions and the voices that ultimately shape public policy.